**Q: One of our tools isn't among the services Claude Tag has instructions for. Does that mean we're stuck?**

Not if the tool has an API. A Claude Tag admin can add any app that has an API as a custom connector or as a custom MCP (Model Context Protocol) server, and that includes services with no connection guide. The Connect a custom service page describes the credential types and the form fields. As with any service, connect a dedicated account for Claude and not your personal login, because anyone in a channel where the connector applies can use it through Claude.